**Q: My NVFLARE job ended with EXECUTION_EXCEPTION and I don't know why. Does the NVIDIA FLARE plugin for Claude have anything for that?**

The skill for this is `nvflare-diagnose-job`, part of the NVIDIA FLARE plugin in the Claude marketplace. It is meant for when a user asks why a reported NVIDIA FLARE (NVFLARE) job failure signal occurred, and a job ending with `EXECUTION_EXCEPTION` is one of the signals that its description names. The full set is a job that failed, stalled, timed out, lost clients, ended with `EXECUTION_EXCEPTION`, or produced suspicious errors. The plugin's `nvflare-autofl` skill is the wrong choice here, since its description says not to use it for diagnosis-only work.